A platform engineer routes his team's Claude Code traffic through an internal gateway. After one update the model picker showed the gateway's models, and after a later update that list was gone. He wants to know what changed.

Two releases explain it. Claude Code 2.1.126 made the `/model` picker list models from the gateway's `/v1/models` endpoint whenever `ANTHROPIC_BASE_URL` points at an Anthropic-compatible gateway. That discovery was automatic in versions 2.1.126–2.1.128. Version 2.1.129 made it opt-in, so from that release the picker queries the gateway only when an environment variable asks for it:

```bash
CLAUDE_CODE_ENABLE_GATEWAY_MODEL_DISCOVERY=1
```

With that variable set and `ANTHROPIC_BASE_URL` still aimed at the gateway, the engineer gets the gateway's models back in `/model`.